"Pattern not matching" is a troubleshooting entry in the README for hookify, the Anthropic plugin whose markdown rules use Python regex syntax. It offers three pieces of advice: test the regex directly in Python, use unquoted patterns in YAML to avoid escaping issues, and start simple before adding complexity. The suggested test command is:

```bash
python3 -c "import re; print(re.search(r'pattern', 'text'))"
```